"Enforcement Responsibilities" in the Code of Conduct of anthropics/claude-code-playground assigns community leaders the job of clarifying and enforcing the standards of acceptable behavior. They will take appropriate and fair corrective action in response to any behavior they deem inappropriate, threatening, offensive or harmful. Leaders also have the right and responsibility to remove, edit or reject comments, commits, code, wiki edits, issues and other contributions that are not aligned with the Code of Conduct, and they will communicate reasons for moderation decisions when appropriate.